Why, a newly hired paralegal asks, are the letters his team sends before suing kept apart from the tracked cases? The `litigation-legal` plugin in Anthropic's claude-for-legal repository separates `demand-letters/` from `matters/` for three reasons. First, not every demand letter rises to a tracked matter: small-dollar payment demands and routine collections don't need a row in the matter log. Second, every demand letter has the same workflow shape (intake → draft → send → checklist), whether or not it later becomes a matter. Third, when a letter does become a matter, the matter's `matter.md` file cross-links back to the letter's folder, so the drafting history stays with the letter. The routine collection notice the paralegal is filing can therefore sit in `demand-letters/` with no log row at all.